# How to deal with missing packages in a Claude Code plugin

When Claude Code copies a plugin into its cache, it also tries to install the npm or Bun packages declared in the plugin's `package.json`, so that hooks and MCP servers can load them. A failed or skipped install doesn't stop the plugin from loading. Only the parts that rely on the absent packages may break, so a plugin can look enabled while one of its MCP servers doesn't work.

1. **Look for the note.** Open `/plugin` in a session, or run this in your shell:

   ```bash
   claude plugin list
   ```

   Both show a note on an enabled plugin when its cached copy has a lockfile, has a `package.json` with runtime dependencies, and has no `node_modules` directory.

2. **Read which case applies.** The note distinguishes an install that didn't finish from an install that can't run for this plugin.

3. **Retry an unfinished install.** Start an update yourself with `claude plugin update`. Even if it answers `<name> is already at the latest version (<version>).`, which means the computed version is unchanged and the cached copy isn't replaced, a user-started update can retry the unfinished dependency install in that copy.

4. **Supply what the automatic install can't.** Install the dependency from a hook into the plugin's persistent data directory, `${CLAUDE_PLUGIN_DATA}`. This route covers:
   - packages that need their lifecycle scripts in order to build
   - Python dependencies
   - plugins locked with Yarn or pnpm
   - dependencies that aren't registry packages, such as git dependencies